**`models.settings`: a file-only override of the model catalog**

`models.settings` has no default and no environment variable, so it exists only in the settings file of a self-hosted Claude Managed Agents server (`compose.config.yaml` on Docker Compose, the chart's `server.config` value on Kubernetes). Its keys are model IDs. An entry does one of two things to the catalog that is built into the server: it modifies a model already there, or it introduces another. When modifying, any field the entry omits retains its built-in value.